**Which credential downloads a session's memory stores?**

Memory store downloads on a self-hosted Claude Managed Agents worker are authorized per session, with a credential that comes with the claimed work item: its `secret`. The environment key should stay out of a per-session container, as it grants access to every session in the environment. Running on the secret alone needs Python SDK 1.5.0, TypeScript SDK 0.125.0 or Go SDK 1.72.0, or later. To deliver it, set `ANTHROPIC_WORK_SECRET`, which `EnvironmentWorker`'s `handle_item()` reads, or supply the explicit option: Go's `WorkSecret`, TypeScript's `workSecret`, Python's `work_secret=`.